Months ago a podcast producer taught Claude a routine for writing show notes. The show has since dropped its sponsor segment, yet the notes still include that heading, and she can't remember where the routine is stored.

What she saved was a custom Skill, a folder of instructions, scripts, and resources that Claude loads for a specialized task. It lives under Customize > Skills in Claude's left sidebar. That list shows all the Skills available to her, both Anthropic's built-in Skills and her custom ones.

She has two ways to fix it. She can edit the skill manually, or she can ask Claude in chat, for example: "Edit my show notes skill to remove the sponsor segment." Claude then updates the skill's files for her. The same approach lets her keep improving the skill through iteration.